Workflows triggered by `pull_request_target` usually carry a code-execution risk. One way to avoid it is to leave the pull request's branch unchecked-out and obtain the PR's metadata from the GitHub API alone. Agent Approval Check, which is published in the anthropics/claude-code-action repository and gates agent-authored PRs on human approvals, works this way, and its README says that the usual risk therefore does not apply to it.